Advertisers who use LinkedIn Campaign Manager can find a Claude marketplace plugin aimed at six jobs: auditing an account, spotting wasted spend by job title, seniority and company, checking the Insight Tag and conversion tracking, reviewing and building Lead Gen Forms, building a campaign, and recapping results. The plugin that packages these LinkedIn Ads skills is called LinkedIn Ads Skills by PaidSync.ai.